Getting the Claude API to accept a cross-origin (CORS) request straight from a browser has a cost and a limit. The cost is that the key sits in page code that any user can read. The limit is that settings like HIPAA readiness or legacy zero data retention (Legacy ZDR) block the request regardless. Acceptance otherwise requires the header `anthropic-dangerous-direct-browser-access: true`, and in the TypeScript SDK the option that sends it is `dangerouslyAllowBrowser`, set to `true`.